**Checking whether a read wildcard works in the Claude Code sandbox on Linux or WSL2**

To tell whether a wildcard in a sandbox read rule takes effect on Linux or WSL2, write the entry out as its full path and find the first directory name. A wildcard placed after that name works. When the home directory is `/home/alice`, `~/keys/*.pem` expands to `/home/alice/keys/*.pem`, where the `*` sits past `home`, so the entry is valid. An ending of `/**` is also accepted and makes `~/build/**` equivalent to `~/build`. This test applies to Claude Code's `sandbox.filesystem.denyRead` and `allowRead` lists, and to `ask` entries for reads.